The `stakeholder-summary` skill in the commercial-legal plugin of Anthropic's claude-for-legal repository gives Claude this instruction: "Do not omit a named approver from the reconciliation because the stakeholder wouldn't recognize the name." The reconciliation compares approvers named in a contract review with escalations actually routed. The skill notes that business stakeholders often do not know who the Privacy Officer or CISO is. That is no reason to drop them, because the reconciliation is internal-facing and tells the lawyer sending the summary whether all the routing is done.